**Q: Zoom Windows Meeting SDK controller getters always hand back a valid object, so a null check is wasted effort, isn't it?**

Keep the check. A controller obtained with `meetingService->Get[Feature]Controller()` might not be available, so the SDK architecture guide in the Zoom plugin of anthropics/knowledge-work-plugins says to test it for `nullptr`. Once you have a valid pointer, register your listener with `controller->SetEvent(new YourListener())` and call the controller's methods to use the feature. For audio, the sequence looks like this:

```cpp
IMeetingAudioController* audioCtrl = meetingService->GetMeetingAudioController();
if (!audioCtrl) return;

audioCtrl->SetEvent(new AudioEventListener());
audioCtrl->JoinVoip();
```

`meetingService` is the `IMeetingService` object, `AudioEventListener` is a class implementing `IMeetingAudioCtrlEvent`, and `JoinVoip()` is the controller method that joins audio.